**Accept or reject: grading candidate values for the EFS Terraform variables**

`customer-bucket-setup.tf` is the Terraform file that creates an Amazon S3 bucket for Enterprise Frontier Safeguards (EFS) on Claude Platform. It has six input variables. You must supply `bucket_name`, `organization_id` and `region`. The other three have defaults: `user_profile_id` is empty, `transcripts_expiry_days` is 28 and `review_expiry_days` is 2555. Decide whether each value below passes validation, then check the verdict.

| Variable | Candidate | Verdict |
|---|---|---|
| `bucket_name` | `harbor-efs-01` | Accepted |
| `bucket_name` | `harbor.efs` | Rejected: only lower-case letters, digits and hyphens are allowed, 3 to 63 of them |
| `bucket_name` | `harbor-efs-` | Rejected: the last character must be a letter or digit |
| `organization_id` | `Harbor_Org` | Rejected: upper case fails; the limit is 1 to 128 lower-case letters, digits, `.`, `_` and `-`, with a letter or digit at each end |
| `region` | `us-east-1` | Accepted: it is an AWS region name |
| `user_profile_id` | `customer-42` | Rejected: a value must be `uprof_` plus 1 to 58 letters, digits and `_` |
| `user_profile_id` | empty | Accepted |

The last row passes validation but can still be wrong. If the bucket serves one customer of a company that offers Claude to its own customers, pass that customer's ID on every apply unless it is written into your copy. With it, the external ID is `anthropic-efs:<organization_id>:<user_profile_id>`. Without it, the external ID is `anthropic-efs:<organization_id>`, and the roles accept Anthropic's calls for the whole organization, possibly including that company's other customers.

Valid values do not make the published copy deployable. The version in Anthropic's documentation is for reading only and holds `o-xxxxxxxxxx` where Anthropic's AWS organization ID belongs. Apply the file that the Claude Console gives you.